**First time modeling these payloads. In my Inference hooks types, which fields on `actor` and on labels can I mark as always required?**

Across all present and future kinds, only `type`. In the frames that Inference hooks (Claude Enterprise only) send to your AI security server, `actor` is a union discriminated on `type`, meaning that `type` tells you which other fields to expect. `"user"` is the only kind sent today, but your server must ignore new `actor.type` values, and a future kind guarantees nothing beyond the presence of `type`.

Labels work the same way: when a label's `type` is unrecognized, `type` is the only field sure to be there. Check `type` first, then read kind-specific fields only for kinds you know.